**`multiagent_20261001`: two mechanisms, two configurations**

`multiagent_20261001` is the config type for a coordinator in Claude Managed Agents (beta), and it treats subagent threads and workflow runs separately. Threads are set under `subagents` and runs under `workflows`. Each key has `"type": "enabled"`, a `predefined_agents` list of its own and an `inline_agents` setting of its own. Because the lists are separate, the research example writes the cheap worker's ID twice, as this Python value shows:

```python
{"type": "multiagent_20261001",
 "subagents": {"type": "enabled", "predefined_agents": [worker.id, {"type": "self"}],
               "inline_agents": {"type": "disabled"}},
 "workflows": {"type": "enabled", "predefined_agents": [worker.id],
               "inline_agents": {"type": "disabled"}}}
```